`create`, `retrieve` and `results` under `client.messages.batches` carry a Claude Message Batch from start to finish in the Anthropic Python SDK. Step one prepares a list of `Request` objects. Step two passes it to `create`. Step three calls `retrieve` repeatedly, with a `time.sleep` between calls, until `processing_status` equals `"ended"`. Step four iterates `results`.

```python
import time

# requests: a prepared list of Request objects
batch = client.messages.batches.create(requests=requests)

while True:
    batch = client.messages.batches.retrieve(batch.id)
    if batch.processing_status == "ended":
        break
    time.sleep(10)

for result in client.messages.batches.results(batch.id):
    print(result.custom_id, result.result.type)
```